**Removing a tool or requiring approval for it in Code sessions**

An administrator of Claude Desktop on third-party (3P) has two ways to restrain the tools available in Code, the app's embedded Claude Code interface. When a tool shouldn't be present in a session at all, it can be taken out, and the key for that is `disabledBuiltinTools`. When a tool may stay but its use should need approval, the matching key is `builtinToolPolicy`.